# Decision Guide: Mismatched Datasets in Cross-System Integration

Datasets from different systems (technologies, studies or labs) can differ in more than batch effects. The sysVI reference of the scvi-tools skill, in the bio-research plugin of anthropics/knowledge-work-plugins, gives a check or remedy for four kinds of mismatch.

**Do the datasets measure different genes?** Count the overlap:

```python
common_genes = adata1.var_names.intersection(adata2.var_names)
print(f"Common genes: {len(common_genes)}")
```

If the shared set is too small, the suggested options are gene mapping or imputing the missing genes. The reference's troubleshooting table names different platforms as the cause of few common genes and gene name mapping as the solution.

**Were they sequenced to different depths?** Give the model depth as a continuous covariate:

```python
adata.obs["log_counts"] = np.log1p(adata.obs["total_counts"])

scvi.model.SCVI.setup_anndata(
    adata,
    layer="counts",
    batch_key="sample",
    continuous_covariate_keys=["log_counts"]
)
```

**Do cell type proportions differ between systems?** Tabulate the distribution of cell types within each system:

```python
import pandas as pd

ct_dist = pd.crosstab(adata.obs["system"], adata.obs["cell_type"], normalize="index")
print(ct_dist)
```

When the table shows a very unbalanced distribution, there are two options to consider. One is to subsample until the types are balanced. The other is to use scANVI with labels, so that rare cell types are preserved.

**Does one system dominate the result?** The troubleshooting table traces this to unbalanced dataset sizes and recommends subsampling the larger dataset.

Subsampling therefore appears twice, for different imbalances: once for cell type composition across systems, and once for the overall size of a dataset.